The AI system inventory is a section of the practice profile in the `ai-governance-legal` plugin, part of Anthropic's claude-for-legal repository. For each AI system it records the role (provider, deployer and so on) and the tier under the EU AI Act. It appears among the customizable groups that `/ai-governance-legal:customize` lists, but it also has a dedicated editor, run with `/ai-governance-legal:ai-inventory`.